What an Admin API key did on the Admin API is logged separately from what it did on the Claude Compliance API. The Activity Feed files Admin API calls under other activity types, so the filter `activity_types[]=compliance_api_accessed` hides them and must be left out of the query. Matching on `api_key_id` is also the wrong test, because the identifier used for these calls carries a different prefix. The entries to keep are those with `actor.type` set to `admin_api_key_actor` and an `actor.admin_api_key_id` that matches the key.